**What happens during and after automatic model fallback**

Automatic model fallback in Claude Code handles requests that a model's safety classifiers flag. When Claude Code switches a flagged request to the fallback model for its refusal category, it re-runs the request on that model. In the main conversation, it shows a notice in the transcript. The session then continues on the fallback model, and running `/model` lets the user return to the original model.